A craft brewery's developer generates label copy with Claude in Microsoft Foundry and has read that Anthropic offers an arrangement with no data retention. He plans to switch it on himself before Friday's release.

The arrangement is legacy zero data retention (Legacy ZDR), and on Foundry a customer obtains it by request. The brewery can go to either of two contacts: its Anthropic account team or its Microsoft seller. Asking doesn't guarantee the result, because Legacy ZDR is offered to eligible customers and Anthropic has to approve it.

Until Anthropic has enabled it for the brewery's Azure subscription, Legacy ZDR is off for those calls, so the developer shouldn't describe it as active while the request is open. The process is the same whether the deployment uses the Hosted on Azure option or the Hosted on Anthropic option.